**Could someone show working Python for freezing an MCP server's tools?**

With the beta MCP connector in the Python SDK, send one unpinned request, find the `mcp_tool_listing` block that records the server's tools, then resend with those tools in the toolset:

```python
import anthropic

client = anthropic.Anthropic()
mcp_servers = [{
    "type": "url",
    "url": "https://example-server.modelcontextprotocol.io/sse",
    "name": "example-mcp",
    "authorization_token": "YOUR_TOKEN",
}]
messages = [{"role": "user", "content": "What tools do you have available?"}]

first = client.beta.messages.create(
    model="claude-opus-5-6",
    max_tokens=1024,
    betas=["mcp-client-2026-09-15"],
    mcp_servers=mcp_servers,
    tools=[{"type": "mcp_toolset", "mcp_server_name": "example-mcp"}],
    messages=messages,
)
listing = next(block for block in first.content if block.type == "mcp_tool_listing")

second = client.beta.messages.create(
    model="claude-opus-5-6",
    max_tokens=1024,
    betas=["mcp-client-2026-09-15"],
    mcp_servers=mcp_servers,
    tools=[{
        "type": "mcp_toolset",
        "mcp_server_name": "example-mcp",
        "tools": [
            {"name": tool.name, "description": tool.description, "input_schema": tool.input_schema}
            for tool in listing.tools
        ],
    }],
    messages=messages,
)
```

The response `second` contains no `mcp_tool_listing` block, because the API uses the pinned entries and doesn't ask the server. The `mcp-client-2026-11-21` header supports pinning too.